Anthropic's Python SDK, in v1.0 and later, has a tool runner that does not support `compaction_control`, the parameter for having the SDK itself summarize a long Claude API conversation. Compaction is still within reach for Python code that uses the tool runner, but it happens on Anthropic's servers. To use server-side compaction at a token threshold, pass the `compact_20260112` edit in the request's `context_management` parameter.